**Which settings in the Python Claude Agent SDK deal with resuming, forking or storing sessions, and what are they set to out of the box?**

They are fields on `ClaudeAgentOptions`, the SDK's configuration dataclass:

```python
continue_conversation: bool = False
resume: str | None = None
session_id: str | None = None
fork_session: bool = False
resume_session_at: str | None = None
resume_drops_turn: str | None = None
enable_file_checkpointing: bool = False
session_store: SessionStore | None = None
session_store_flush: SessionStoreFlushMode = "batched"
load_timeout_ms: int = 60_000
```

The three booleans start off `False`, `session_store_flush` starts as `"batched"`, and `load_timeout_ms` is `60_000`. Set `continue_conversation=True` to pick up the most recent conversation, or pass a session ID to `resume`. `session_id` replaces the auto-generated ID and must be a valid UUID. It can't be combined with `continue_conversation` or `resume` unless `fork_session` is also set.